**Anatomy of an `image` content block**

People who use Claude's vision feature in claude.ai simply upload a picture or drag and drop it into the chat, and Playground users in the Claude Console add one to a **User** message block. The third route into this stable feature, an API request, requires describing the image in a structure called a content block: one item in the `content` list of a user message.

The block has an outer `"type": "image"` and a nested `source` object. The source's own `type` says where the image comes from and determines which other fields are present.

| `source.type` | Other fields | Where the image lives |
|---|---|---|
| `"base64"` | `media_type`, `data` | Encoded in the request body |
| `"url"` | `url` | Hosted online |
| `"file"` | `file_id` | Uploaded earlier to the Files API |

A URL block is self-contained, and a text block with the question goes after it in the list:

```python
url_block = {"type": "image", "source": {
    "type": "url",
    "url": "https://platform.claude.com/docs/images/vision-example.jpg",
}}
```

A file block depends on an earlier upload. In the Anthropic Python SDK, `client.files.upload` receives the file opened in `"rb"` mode, and the `id` of the result becomes the `file_id` used in `client.messages.create`:

```python
client = anthropic.Anthropic()
with open("vision-example.jpg", "rb") as f:
    file_upload = client.files.upload(file=("vision-example.jpg", f, "image/jpeg"))

file_block = {"type": "image", "source": {"type": "file", "file_id": file_upload.id}}

message = client.messages.create(
    model="claude-opus-5-6",
    max_tokens=1024,
    messages=[{"role": "user", "content": [
        file_block,
        {"type": "text", "text": "Describe this image."},
    ]}],
)
```

Only the first row of the table is available on Amazon Bedrock and on Claude Models on Google Cloud (Google managed). Neither `url_block` nor `file_block` can be used on those platforms.